Marcus administers developer tools for two hundred engineers. Some have started installing add-ons that change how Claude Code behaves, and his current control is a wiki note asking people to check with him first.

Those add-ons are mods: plugins whose JavaScript or TypeScript handlers run inside Claude Code with the user's permissions, on by default. Administrators decide whether mods run, and which ones, through managed settings, so Marcus can replace the note with an actual setting. One organization option is `allowManagedModsOnly`. When it stops a mod, the plugin stays installed, and the plugin's skills, commands, agents, and MCP servers still load.

He can also enforce a policy with a mod of his own. The public source of the `sec-default` mod, in the `mods` directory of the Claude Code repository on GitHub, is a model for a mod that enforces policy.